# Decision guide: can Update Service Account make this change?

The Claude API's Update Service Account endpoint edits a service account, which is a named non-human identity within the caller's organization. Its reach is narrow, so it helps to match the goal against the endpoint before writing a request.

**First question: is the account archived?** If so, no update is possible, and the endpoint answers with HTTP status 400.

**Second question: what needs to change?**

| Goal | Possible with this endpoint? | Request body |
|---|---|---|
| Rename the account | No, `name` cannot be changed | None |
| Make it a developer | Yes | `{"organization_role": "developer"}` |
| Make it an admin | Yes, though a user OAuth token or Console session may be needed | `{"organization_role": "admin"}` |
| Keep the role as it is | Yes | Omit `organization_role` or send `null` |
| Rewrite the description | Yes | `{"description": "New text"}` |
| Erase the description | Yes | `{"description": null}` |

Only `description` and `organization_role` are mutable. The role parameter is optional, replaces the org-level role, and accepts the values `"admin"` and `"developer"`.

Two rows of the table use `null` for opposite purposes. A null `description` wipes the text, while a null `organization_role` is a request to change nothing.

**Third question: is the goal really about authorization?** A service account is a pure identity, consisting of a name plus an organization. Authorization sits on the things that reference the account, which are federation rules. A change to a federation rule is not among the things that this endpoint's two body parameters express.